# Design note: when Claude Code's `/rewind` leaves a file alone

A `/rewind` code restore in Claude Code returns tracked files to their state at a checkpoint, which can mean writing some paths and deleting others. For certain paths, Claude Code skips the operation instead of writing or deleting through them, and it reports the skip.

Two messages describe an incomplete restore:

- `Restored the code, but skipped N files` is a warning. Some tracked paths were skipped, and those files were left untouched.
- `No files were restored` is an error. Nothing was restored at all.

The warning names the conditions that lead to a skip:

1. The tracked path is, or became, a link or another non-regular file.
2. Its directory changed since the checkpoint.
3. It is on another computer and the session was resumed.
4. It is behind a link in a folder that sandboxed commands can write.
5. Its backup could not be safely read.
6. A file could not be backed up, in which case files created since may be kept too.

Because a skipped file keeps whatever it held before the restore, the remaining work falls to the user, and for links the right action depends on who made them. Dotfile managers and pnpm are examples of tools through which a user creates links. When the skipped path is such a link or passes through one, ask Claude to reverse its edits or change the file by hand. When you did not create the link, inspect the path first and don't trust its contents until you have.